`zoom`, a browser tool in Anthropic's beta Messages API, returns a cropped screenshot of a viewport region, scaled up for closer inspection. It is useful for small icons, buttons or text. The `region` input is an array of exactly four numbers, [x0, y0, x1, y1], given in the same viewport-pixel space as a full screenshot. A `tab_id` is optional.

```json
{
  "name": "zoom",
  "toolset_name": "browser",
  "input": {"region": [100, 50, 400, 250]}
}
```